Amara wants Claude Code at her agency to use only company-approved tool servers. She found a single on/off setting that sounded right, set it to `true` in the console, and nothing changed.

The setting was `allowManagedMcpServersOnly`, in the JSON on the Enterprise Admin Console's **Claude Code** page. Claude Code applies it when it is `true`, but only together with an `allowedMcpServers` list. Amara needs both:

```json
{
  "allowManagedMcpServersOnly": true,
  "allowedMcpServers": [
    { "serverCommand": ["node", "/opt/example/mcp-server.js"] }
  ]
}
```

Four MCP server settings are applied from this JSON. `deniedMcpServers`, `disabledMcpjsonServers`, and `allowedMcpServers` each take a list, and `allowManagedMcpServersOnly` takes `true`. If **Allowed plugin MCP servers** is filled in on the **Connectors** page, Claude Code ignores the `allowedMcpServers` list in the JSON.